**Technical precision, examples and constraints**

"Use technical precision" and "Provide examples and constraints" are two prompting recommendations for Claude Code in Anthropic's agentic coding guide. The first swaps vague terms for specific technical language: "make it faster" becomes, for example, "optimize the database query to reduce response time from 2 seconds to under 500ms." The second shows Claude Code what success looks like through something concrete, such as an existing API pattern or a style guide, which the guide says gives clearer direction than abstract requirements.